Between 1 and 128 custom tools, each with a different name, can be excluded from supplying fetchable URLs to the web_fetch tool of a Managed Agents agent on Amazon Bedrock. Excluding nothing is expressed with "all", because an empty exclusion list is rejected. The Anthropic Terraform provider's `anthropic_beta_bedrock_agent` data source shows the excluded tools in the read-only list `tools.agent_toolset_20260401.configs.web_fetch.url_sources.client_tool_results.except.tools`.